A junior analyst at a manufacturer asked Claude to populate the department's quarterly template in Excel. The tabs are filled, no cell shows an error, and he is ready to mark the job finished.

One step remains. A best practice for Claude for Excel, the add-in for Pro, Max, Team and Enterprise plans, is to always review changes before finalizing work. A second is to verify that the outputs match the organization's standards and the user's own judgment.

For the analyst this means two checks. He goes through what Claude changed and compares it with his department's conventions for such reports. Then he asks himself whether the numbers make sense given what he knows of the quarter. Where a figure looks odd, he can ask Claude about it and follow the cell-level citations in the answer.